**Keeping one budget line steady across scenarios**

Some spending can't move much when revenue changes; an operations line made up largely of rent is a typical case. To have such a line stay steady in every scenario, tell Claude about it when typing the budget into the chat, with wording like "ops is mostly rent." Mentioning fixed categories in the prompt is how a user gets Claude's side-by-side budget scenario comparison to leave those costs in place.